**`claude-gateway-execution` role**

`claude-gateway-execution` is the ECS execution role in the Claude apps gateway AWS example. The ECS agent itself uses it to pull the gateway image from Amazon ECR and to inject values from AWS Secrets Manager. It is a separate role from the task role that calls Bedrock. It carries the managed policy `AmazonECSTaskExecutionRolePolicy`, plus `secretsmanager:GetSecretValue` and `secretsmanager:DescribeSecret` on three secrets: `gateway-jwt-secret`, `gateway-oidc-client-secret`, and `gateway-postgres-url`.

```bash
aws iam attach-role-policy --role-name claude-gateway-execution \
  --policy-arn arn:aws:iam::aws:policy/service-role/AmazonECSTaskExecutionRolePolicy
```